A pull request for a birdwatching log app gets a review comment: the allowlist that validates model names for background agent jobs contains only Opus and Sonnet entries, so a teammate's `claude-haiku-5-5` setting was rejected by the app's own check.

The allowlist is too narrow. Claude Managed Agents, Anthropic's beta agent harness on managed infrastructure, also supports three other model families:

* **Fable:** `claude-fable-5-2`, `claude-fable-5-1`, `claude-fable-5`
* **Mythos:** `claude-mythos-5-2`, `claude-mythos-5-1`, `claude-mythos-5`, `claude-mythos-preview`
* **Haiku:** `claude-haiku-5-5`, `claude-haiku-4-5-20251001`

Adding these nine IDs exactly as written fixes the check, and the older Haiku entry keeps its date suffix. The chosen ID is set when creating the agent, the definition that combines the model with a system prompt, tools, MCP servers and skills.